`artifact_listed_by_default_since` is a Claude Compliance API update type whose values are date-time strings, not booleans. It appears in `ClaudeOrganizationSettingsUpdated` activities when the time from which organization-shared artifacts are listed by default changes. Artifacts created before the `current_value` time are not listed by default, and 1970-01-01T00:00:00Z covers all of them. A null `previous_value` means no time had been set.

```json
{
  "type": "artifact_listed_by_default_since",
  "previous_value": null,
  "current_value": "1970-01-01T00:00:00Z"
}
```